`zva_report:read` is the classic Zoom OAuth scope for viewing ZVA (Zoom Virtual Agent) engagements, according to the classic scopes reference in the Zoom plugin, which lives at `partner-built/zoom-plugin` in Anthropic's knowledge-work-plugins repository. Its listed description is "View zva engagements". The reference associates five APIs with it: Get ZVA query details, Get ZVA transcripts, Get ZVA variable details, Get ZVA engagements and Get ZVA Surveys.